**Claude Opus 4.6, Opus 4.5, Sonnet 4.5, and Haiku 4.5: watermarked text**

Claude Opus 4.6, Claude Opus 4.5, Claude Sonnet 4.5, and Claude Haiku 4.5 were named in the Claude Platform release notes of November 16, 2026 as models whose generated text carries Anthropic's text watermark. This held on supported platforms, which the Claude Help Center article "How Claude marks AI-generated content" lists. There was one exception: a request to any of these four models with a non-default value for `temperature`, `top_p`, or `top_k` might return text without the watermark.